Yusuf fixed the problem that kept his Google Cloud KMS key from being accepted for Claude on Google Cloud's Agent Platform, yet a day later the region still shows the key as rejected. He is about to create a brand-new key.

He doesn't need one. In the Claude API's beta Google-managed project data controls, a region whose `cmek` (customer-managed encryption key) status has type `failed` stopped retrying validation before the configured key passed. Its `error` string explains why the region cannot use the key. Validation restarts when the region is sent a key again, and that can be the same key.

Yusuf reads the `error` first:

```http
GET /v1/organizations/providers/google/projects/123456789012/data_controls
anthropic-beta: google-managed-data-controls-2026-09-01
```

Once it matches the problem he fixed, he sends the region the existing key again by updating the data controls.